An oral-history archive's agent summarizes themes across interview transcripts. Most requests cover a handful of interviews, which it hands to copies of itself, but a curator occasionally asks about a collection of four hundred.

In Claude Managed Agents (beta), a multiagent coordinator whose work splits into independent pieces should also have dynamic workflows. A workflow run handles work with many pieces, such as hundreds of documents, better than a roster of subagents does. Enable workflows and add a `system` prompt line saying when to start a run, as in this Python example:

```python
agent = client.beta.agents.create(
    name="Archive summarizer",
    model="claude-opus-5-6",
    system="Delegate independent transcripts to copies of yourself. When a request covers hundreds of transcripts, start a workflow run that reads them in parallel and combines the findings.",
    multiagent={"type": "multiagent_20261001",
                "subagents": {"type": "enabled", "predefined_agents": [{"type": "self"}]},
                "workflows": {"type": "enabled"}},
)
```

The exception is a one-question-at-a-time agent delegating one question's reading to itself, which disables workflows unless the question spans hundreds of documents.